Everything in a campsite reservation tool arrives from Claude as text: "4" for guests, "yes" for electricity, "32.50" for the nightly rate. The developer maintains a pile of parsing functions to convert these values.

Declaring real types through structured outputs on the Claude API replaces that pile. The feature makes the reply follow a JSON schema, and all seven basic types are available: object, array, string, integer, number, boolean and null. A `default` property may be attached to any supported type.

```json
{
  "type": "object",
  "properties": {
    "guests": { "type": "integer" },
    "nightly_rate": { "type": "number" },
    "electricity": { "type": "boolean", "default": false },
    "extras": { "type": "array", "items": { "type": "string" } }
  },
  "required": ["guests", "nightly_rate", "electricity", "extras"],
  "additionalProperties": false
}
```

Tools marked `strict: true` accept the same types. Certain schema rules and limits vary on Claude 5.5 and earlier models.